The payroll-prep skill in Anthropic's small-business plugin routes every anomaly flag, meaning a timesheet item that looks wrong, to the business owner. Claude is told never to correct one silently. The skill explains why with the missed punch: it has a real answer that only the employee and the owner know, and a plausible guess in its place "becomes a wrong paycheck that looks correct on the report."